A chief of staff at a growing company sees that more meetings mean more notes than anyone can read. He asks whether the vendor he's evaluating is planning for bigger organizations, where the hard part is getting the relevant item to the relevant person. Kevin Jacyna, co-founder of Circleback, addressed that aim in Anthropic's case study: "We're excited to continue building an insanely good experience for larger teams where content is categorized and surfaced to the right people, at the right time." For this goal, Circleback values what it describes as Claude's nuanced understanding and reliable performance. The meeting platform integrated Claude Haiku 3.5 and Claude Sonnet 4 at the time of the case study.